**What `server_timeout` says about `content`**

`stop_reason: "server_timeout"` reports that the Claude Messages API ended a request at or before its server timeout. The value is tied to Resumable Messages, a beta feature, and a request that does not enable them never receives it. In such a response, `content` holds only the complete blocks. The application should therefore handle the response as truncated and not as a finished answer.